After the first page of results, a collector at an esports tournament organizer sends follow-up requests containing only the cursor. The developer assumed the filters from the first call no longer needed repeating.

When reading Security posture activities (type `org_security_control_attestation_updated`) from the Compliance API Activity Feed on Claude Platform, the query stays the same for the whole run. Compute `created_at.gte` once, at the start of the run, in UTC and URL-encoded. Send the same filters and the same `order` on every page, adding only `after_id`:

```text
query = activity_types[]=org_security_control_attestation_updated
      & created_at.gte={now - 4 hours}
      & order=asc
      & limit=5000

first page:  GET /v1/compliance/activities?{query}
later pages: GET /v1/compliance/activities?{query}&after_id={cursor}
```

Here `cursor` is the previous page's `last_id`. The next scheduled run computes a fresh `created_at.gte` and keeps it fixed in the same way.